Some keys have no organization of their own, and every request they make to retrieve a Plugin version has to state which organization to read. They do so with a UUID or an ID that starts with `org_`. For such keys, the otherwise optional query parameter `organization_id` is mandatory on Get Plugin Version, the Plugins API endpoint of the Claude API that is open to Claude Enterprise organizations only.